Zendesk's custom agents, which run on Claude, take only the actions that each customer decides to allow. Anthropic's Zendesk case study says Zendesk was also shipping ways to watch and test the agents, including a log of every tool call, simulated conversations and A/B testing. "Our customers are asking for exactly the same things we need internally," said Abhinay Kathuria, Director of AI/ML at Zendesk. "A lot more agent observability, and how to test these agents in production."